The HIPAA status of Claude's prompt caching is Eligible. In other words, the feature that lets the API resume from a cached prompt prefix is eligible for HIPAA readiness, and the endpoint this applies to is `/v1/messages`. HIPAA is listed separately from zero data retention, which is also Eligible but carries restrictions for Covered Models.